Three companies building with Claude used budget they had already committed to Anthropic to buy more of the outside tools they depend on. Two of them, Power Digital and ThoughtSpot, added Snowflake capacity, and the third, CodeRabbit, moved to a larger Vercel plan. All three purchases went through Claude Marketplace. Anthropic told their stories on September 23, 2026, in an article titled "How CodeRabbit, Power Digital, and ThoughtSpot scale with Snowflake and Vercel on Claude Marketplace."